A 500k-token request to Claude Sonnet 4.6 or Claude Opus 4.6 needed no special handling on the Claude API after March 13, 2026. It went through without a beta header, was priced at the standard rate, and fell under the account's standard rate limits, because the separate 1M limits had been dropped for every supported model. These terms came with the end of beta, on those two models, of the 1M token context window. Claude Sonnet 4.5 and Claude Sonnet 4 kept the beta status at that time.